**Scoping memo: what a Ruby service can use from Claude Platform**

**Question.** Our tutoring backend is written in Ruby. Can it call Claude directly, and what is missing?

**Available.** The Anthropic Ruby SDK supports the Claude API. We add it with `gem install anthropic` and load it with `require "anthropic"`.

**Available in beta.** If the tutor later needs tools, the SDK has a tool runner at `client.beta.messages.tool_runner()`. The plan should label anything built on it as depending on a beta feature.

**Not available.** The Agent SDK is not yet offered for Ruby, so the design cannot assume it.

**Credential constraint.** The key issued to this service isn't scoped to one workspace. Such a key must name a workspace, which means passing `workspace_id: "wrkspc_..."` on each `create` call.

**Prototype.** The first feature asks Claude Opus 5.6 to work an arithmetic problem with adaptive thinking and handles reasoning and answer separately:

```ruby
require "anthropic"

client = Anthropic::Client.new

message = client.messages.create(
  model: :"claude-opus-5-6",
  max_tokens: 16000,
  workspace_id: "wrkspc_...",
  thinking: { type: "adaptive" },
  messages: [{ role: "user", content: "Solve: 27 * 453" }]
)

message.content.each do |block|
  case block.type
  when :thinking then puts "Thinking: #{block.thinking}"
  when :text then puts "Response: #{block.text}"
  end
end
```

The `thinking:` argument requests adaptive mode. In the response, a `:thinking` block is read with `block.thinking` and a `:text` block with `block.text`, so the `case` statement picks the accessor by type.